A developer building a market-research assistant wants to run it on Anthropic's Claude Managed Agents service, inside a workspace whose traffic Anthropic otherwise doesn't retain. He assumes that the agent's conversations inherit the workspace's treatment.

The workspace uses Enterprise Frontier Safeguards (EFS), the beta Zero Data Retention (ZDR) offering, and EFS supports Claude Managed Agents only partly. Sessions can run in some workspaces that use EFS, so his first task is to check the limits on Claude Managed Agents for his own workspace. Even where sessions run, they aren't eligible for ZDR. Anthropic stores each session's data, prompts and responses included, and EFS doesn't cover that data. In his design notes, the developer lists Messages API requests as covered by EFS and Managed Agents sessions as stored by Anthropic.